Sunita supports a design tool, and a furniture maker reports that uploads sometimes freeze. She has listed the clicks that lead to the freeze but suspects the developers will ask for more.

Beyond the steps themselves, the customer-escalation skill in Anthropic's customer-support plugin asks a bug's reproduction steps to cover four more things. Note the environment: browser, OS, account type, feature flags and plan level. Capture the frequency: always reproducible, intermittent, or only under certain conditions. Include evidence: screenshots, the exact text of error messages, network logs and console output. Finally, note what has been ruled out, as in the skill's examples "Tested in Chrome and Firefox — same behavior" and "Not account-specific — reproduced on test account".

Sunita records the customer's browser and plan, labels the freeze intermittent, attaches the console output, and adds the result of trying it on a test account.